**Q: A teammate's Claude API request includes the text editor tool, and its entry has a `type` with a date in it. None of my own tools have that. What is it?**

That dated value is how the entry identifies an Anthropic-schema client tool, meaning a client tool whose schema Anthropic defines. The text editor tool and the bash tool are both examples. They go in the same top-level `tools` parameter as your own tools, but they are declared by a date-versioned `type`. A user-defined tool is instead described by its `name`, `description` and `input_schema`.

Be careful about copying fields from one Anthropic-schema tool to another. Each accepts its own set of fields, so check the page for the specific tool, linked from the Tool reference, before editing the entry.